**Q: I subscribed to Claude Pro through Google Play and upgraded to Max. I expected a prorated discount, but I was billed the full amount. Is that a billing error?**

That's the expected behavior for Google Play subscriptions. When you subscribed to Claude through Google Play, an upgrade charges the full price of your new plan, with no discount on the charge. You still keep the value of your remaining time, because the unused value of the previous plan is converted into extra days on the new plan. As a result, your renewal date lands a few days later than a full month. The prorated credit you had in mind applies to Pro-to-Max upgrades that don't go through Google Play.